**Q: Evals are basically just a reliability gate before shipping, aren't they?**

That is the conventional view, and the Outtake team thinks it misses the larger benefit. From building the Recon Agent, their long-running cyber investigator on Claude, they concluded that for long-running agents the bigger payoff of evals is development speed. Anthropic's July 22, 2026 article summarizes the lesson as "Evals are for speed, not just reliability." The team recommends treating manual "reflections," the reviews people do of an agent's run, as a roadmap to automated evals that tighten development cycles. Outtake's eval suite runs many scenarios at once, which let the team make sweeping changes such as model upgrades and full memory-system refactors with confidence.